`FileDocumentSource` points a document block at a file already uploaded to the Claude Files API. In the Anthropic C# SDK (12.41.0 or later, no beta header), it is the `Source` of a `DocumentBlockParam`, and its `FileID` takes the uploaded file's ID. Below, `meta` is the `FileMetadata` returned by `client.Files.Upload` for a PDF.

```csharp
var message = await client.Messages.Create(new MessageCreateParams
{
    Model = "claude-opus-5-6",
    MaxTokens = 1024,
    Messages =
    [
        new UserMessageParam
        {
            Content = new List<ContentBlockParam>
            {
                new DocumentBlockParam { Source = new FileDocumentSource { FileID = meta.ID } },
                new TextBlockParam { Text = "Summarize this document." },
            },
        },
    ],
});
```